**Q: I assumed the road trip planner's agent uses web search to look up parks. What does setup actually create?**

Web search is off. In Anthropic's road trip planner quickstart, `ant apply` creates four Managed Agents resources and records their IDs in the lockfile `claude-lock.json`.

The first is an environment whose networking is limited to `developer.nps.gov` and `api.windy.com`. The second is a vault, which later holds the vendor credentials. The third is a reviewer agent that runs on Opus with a review-only prompt. The fourth is the planner agent, which has bash turned on and both `web_search` and `web_fetch` turned off. The planner also has a `multiagent` coordinator roster, and that roster names the reviewer's file.